**I cache transcripts using session ID plus `updated_at` as the key. Any product where that goes stale?**

Claude Duet. The Compliance API returns these sessions (beta, Claude Enterprise, `product_surface` of `claude_duet`) through the remote session endpoints, and one can gain messages while `updated_at` stays put. Your cache key wouldn't change, so the new messages would never be downloaded. Refetch these transcripts periodically, whatever the timestamp says, substituting the Claude Duet session's ID:

```bash
curl --fail-with-body -sS \
  "https://api.anthropic.com/v1/compliance/apps/sessions/remote/cse_01WpQrStUvXyZaBcDeFgHjK6/messages" \
  -H "x-api-key: $ANTHROPIC_COMPLIANCE_ACCESS_KEY" \
  -H "anthropic-version: 2026-10-21"
```

Keep paginating until `next_page` is `null`.